The address `mcp.windsor.ai` is where the connector in the Windsor.ai for CRM & Pipeline plugin for Claude connects. That plugin brings CRM data, ad accounts and Google Analytics 4 into Claude by way of Windsor.ai, and the connector it includes for reaching `mcp.windsor.ai` goes by the name Windsor Pipeline.